**Q: We run both Claude Fable 5.2 and Claude Sonnet 5.6. Can one shared "don't overthink" line in the prompt cut thinking on both?**

Don't rely on it, because each model has its own recommended approach, and both start with effort.

On Claude Fable 5.2, lower the effort level rather than adding a prompt. In Anthropic's testing, an instruction to answer directly without deliberating didn't stop Claude Fable 5.2 from thinking at `medium` effort and above.

On Claude Sonnet 5.6, begin with `low` effort. If you want even less thinking after that, add the prompt that was tested specifically on Claude Sonnet 5.6.